A building inspection app turns an inspector's dictated walkthrough into a list of defects. Each entry has a room, a severity and, last, a long comment. A walkthrough that mentions six defects comes back with a list holding one.

This pattern is known in JSON outputs, the part of Claude's structured outputs that shapes the reply to a schema. An array can stop after its first item when the last property of each item is long free text, such as a note.

Two schema edits address it. Make the free-text property required, allowing `null` if the input might lack it. Then list a short required property after it. Here, severity moves to the end of each item:

```json
{
  "type": "object",
  "properties": {
    "room": {"type": "string"},
    "note": {"type": "string"},
    "severity": {"type": "string"}
  },
  "required": ["room", "note", "severity"],
  "additionalProperties": false
}
```